How much can one session of Claude's PR Steward start with on a listed bot's pull request? It gets the lower of two amounts. One is whatever remains of that pull request's limit, which is $10 unless `max_usd_per_pr` changes it. The other is the repository's spend cap. Organization limits stay in force as well. A separate cost can appear where reviews are set to run after every push, because a commit pushed by PR Steward can trigger Code Review.